**Q: My project starts from a gene, not a compound. Is Claude's ChEMBL connector only useful if I already have a molecule in mind?**

No, you can start from the biology. The ChEMBL connector's `target_search` tool queries biological targets, meaning proteins, enzymes and receptors, in EMBL-EBI's ChEMBL database. It searches by target name, gene symbol or organism, so your gene symbol is a valid starting point. For matching targets, Claude gets back protein accessions, Gene Ontology annotations, and cross-references to UniProt and other databases. Those cross-references let you match a ChEMBL target to the record for the same protein in another resource.